**One written rule for risky shell commands**

An infrastructure engineer, Dmitri, wants his Claude Code plugin to review shell commands before they run, covering disk-wiping operations, use of elevated rights and unapproved network calls. He would prefer not to maintain a script.

The plugin-dev toolkit's hook migration guide offers a prompt hook for this, a hook in which an LLM judges written criteria. It is a `PreToolUse` hook with matcher `"Bash"` and a timeout of 15:

```json
{
  "PreToolUse": [
    {
      "matcher": "Bash",
      "hooks": [
        {
          "type": "prompt",
          "prompt": "Command: $TOOL_INPUT.command. Analyze for: 1) Destructive operations (rm -rf, dd, mkfs, etc) 2) Privilege escalation (sudo) 3) Network operations without user consent. Return 'approve' or 'deny' with explanation.",
          "timeout": 15
        }
      ]
    }
  ]
}
```

`$TOOL_INPUT.command` inserts the command into the prompt. The three numbered criteria match Dmitri's concerns, and the prompt asks for 'approve' or 'deny' with an explanation.